A university lab is building an agent that summarizes experiment folders. Each folder mixes plain-text notes, microscope pictures, PDF papers and Jupyter notebooks. A graduate student has started writing a separate opener for each format and exposing them to the agent one by one.

A single prebuilt tool in Claude Managed Agents spans all four. The `read` tool in `agent_toolset_20260401` reads a file from the local filesystem, including text, images, PDFs and Jupyter notebooks. Enabling the toolset makes it available:

```json
{
  "type": "agent_toolset_20260401",
  "default_config": { "enabled": true },
  "configs": [
    { "name": "web_fetch", "enabled": false },
    { "name": "web_search", "enabled": false }
  ]
}
```

Here the web tools are off and `read` stays on. With a `cloud` environment, Anthropic runs `read` on the session's container.